The served-model check establishes which model really handled an eval's requests. In the `/claude-api hillclimb` workflow for improving a Claude-powered app against a fixed eval, it takes a single smoke case. Run that case and read `model` from the response. Your config is the wrong place to look, since it shows only what you asked for. The check must pass before round 1, because a silent server-side substitution of the model invalidates every comparison the climb makes.